**Logs show the second tool call running while the first is still unapproved. Bug?**

*Two calls paused for confirmation in my Claude Managed Agents session, which has async tools. I approved only the later one, expecting it to queue behind the earlier one. It started anyway.*

That is expected behavior in Claude Managed Agents (beta). In a session with async tools, a call that you allow with a `user.tool_confirmation` event can start while an earlier call is still waiting for your answer. The earlier pause doesn't hold the later call back, and the agent's other work can continue during the wait too.

If you don't want the second call to start yet, hold off on sending `"result": "allow"` for it. Each call is answered with the ID of its own tool-use event.